**Decision guide: making an unlisted profile directory readable in srt on Windows**

Anthropic Sandbox Runtime (srt) on Windows (alpha) has a profile grant that opens a built-in list of tool directories to sandboxed commands. Directories off that list, such as documents, projects, `%APPDATA%\Code` or `%APPDATA%\Anthropic`, are not readable through the grant, but they are not denied either.

**One session needs the directory.** Name it in `filesystem.allowRead`, or make it the session's working directory. This is the same handling as for a directory outside the profile.

**Every session needs it, because a tool lives there.** Add it to the grant as an inclusion. At install time:

```typescript
await installWindowsSandboxAsync({
  srtWin,
  profileInclude: ['tools\\cargo'],
})
```

`grantWindowsProfileRead()` takes the same kind of list as `include: [...]`. On the command line the option is repeatable, and the path is absolute or relative to the profile:

```
srt-win profile grant --include <path>
```

**An earlier inclusion should go.** Added inclusions are recorded with the grant and appear as `extraInclusions` in its status. Leaving one out of a later run does not remove it. Pass `replaceInclusions: true` (`--replace-includes`) so that the list given becomes the whole added list.

**A built-in entry is unwanted.** Nothing removes a built-in entry.

**The directory touches an exclusion.** Its position decides the outcome. srt refuses an inclusion that is an excluded path or lies inside one, and it refuses the temporary directory and anything in it. A directory that sits above an excluded path is accepted, but its children are granted one by one instead of the directory being granted whole.